"See what Claude learned about you" is a button offered once a memory import into Claude is complete. Clicking it starts a new conversation with the prompt "I updated my memory. What did you learn about me?" The button exists in both the new and legacy memory experiences. Updated memory appears shortly after the import on the new experience and within 24 hours on the legacy one.